A recipe app adds a unit-conversion tool in the middle of a chat by appending a system message. Ten turns later the developer spots a typo in the tool's description and fixes it in the stored history. He also plans a cleanup job that deletes definitions of tools no longer in use.

Both actions are edits. Under the Claude API beta `inline-tools-2026-09-15`, a tool definition sent in a `role: "system"` message is part of the conversation history. Preserved thinking runs a prefix check, which tests whether the conversation before a replayed thinking block is unchanged, and rewording or deleting a definition message already sent counts as an edit like any other.

He should leave the old message untouched. To fix the typo, he appends a new `tool_addition` with the same name and the corrected description, which replaces the tool from there on. To retire a tool, he appends a `tool_removal`.